**Small-model chatbot that needs auto-summaries**

*Newbie here. I want a Haiku model with token-triggered summarization in plain Messages API calls. Either Haiku version okay?*

Choose Claude Haiku 5.5. It is the only Haiku model listed for Messages API threshold compaction, the beta feature that summarizes older context when input tokens reach a trigger. Claude Haiku 4.5 is not on any Messages API list for it.

Claude Haiku 4.5 does show up for compaction in Managed Agents, where compaction is always on and also in beta. That covers three platforms: the Claude API, Claude Platform on AWS, and Claude Models on Google Cloud (Anthropic managed). For direct Messages API requests, pair Claude Haiku 5.5 with a `compact_20260112` edit and the `compact-2026-01-12` beta header.